**Workspace lists in a CMEK key policy**

Workspace lists appear in some key policies for customer-managed encryption keys (CMEK) on Claude Platform on AWS. Where a policy has them, the key attaches only after the workspace has been added to each list, not merely to one. This affects new workspaces in particular, since a policy has no way to list a workspace that doesn't exist yet. Create the workspace without selecting the key, then add it to the key policy.